A logistics company wants its dispatchers to query a private shipment tracker from claude.ai, and the platform engineer has to tell Kubernetes where the certificate material lives. An MCP tunnel in Claude Enterprise, deployed with the Helm chart, handles this through the `certificates` block of `values.yaml`. The stack's proxy needs a server certificate from a certificate authority (CA) that the tunnel trusts, and three options supply it, each with its own key.

With an Owner's setup token, the setup component creates both:

```yaml
certificates:
  setupTokenSecret: tunnel-setup
```

With your own CA:

```yaml
certificates:
  caSecret: tunnel-ca
```

With your own server certificate:

```yaml
certificates:
  serverCertSecret: tunnel-tls
```

Each value names a Kubernetes Secret in the install's namespace. The engineer picks one block. The setup token route uses the tunnel certificate API, which is in beta.